**Q: I found a file called RUNBOOK.md in the Zoom plugin's Meeting SDK Electron folder. Does the skill need it to work?**

No. That file is the Meeting SDK Electron 5-Minute Preflight Runbook, and it describes itself as a recommended operational convention, not a required skill file. The skill's entrypoint is `SKILL.md`. The runbook belongs to the partner-built Zoom plugin for Claude in Anthropic's knowledge-work-plugins GitHub repository, at `skills/meeting-sdk/electron/RUNBOOK.md` inside the plugin. You use it before deep debugging of a Zoom Meeting SDK Electron integration. It walks through the integration surface, credentials, lifecycle order, event handling and cleanup, and then offers quick probes and a decision tree for common failures.